**Q: We always ship MSIX files as line-of-business apps in Intune and it works fine. I did the same with Claude Desktop and it's failing for most staff. What's different?**

The Claude Desktop for Windows MSIX is packaged per-user, so an Intune line-of-business (LOB) upload installs it in user context, not machine-wide. That install fails for standard users without admin rights.

Machine-wide deployment needs this command run against the package:

```powershell
Add-AppxProvisionedPackage -Online -PackagePath "Claude.msix" -SkipLicense -Regions "all"
```

Intune LOB cannot run that command for you, so deliver it another way. Either pre-stage the package on target devices before users sign in, or wrap the command in a Win32 app or a PowerShell script and deploy the wrapper.